**Layout of the sandbox configuration directory**

The configuration directory of a Linked billing agent sandbox (Claude Platform OAuth, beta) contains two folders side by side, `configs` and `credentials`. The profile goes in `configs/customer.json` and has no `client_id`:

```json
{
  "version": "1.0",
  "authentication": {
    "type": "user_oauth"
  }
}
```

The customer's access token goes in `credentials/customer.json`, where `expires_at` gives the token's expiry time in Unix seconds:

```json
{
  "type": "oauth_token",
  "access_token": "sk-ant-oat01-...",
  "expires_at": 1793635200
}
```